The prefix check on Claude Fable 5.2 tests each `thinking` block against what came before it: the `system` prompt, the `tools`, and the earlier messages. A block is valid only with that same preceding content. If any part changed and a Messages API request sends the block back, the check fails and the request gets a 400 error. Retrying with an identical request body doesn't clear the error.